**When a branch's `CLAUDE.md` isn't picked up by a subagent**

A worktree's branch may hold a different `CLAUDE.md` or `.claude/rules/` directory at its root, and a Claude Code subagent working there can still go without loading them. This happens when the subagent's git worktree is under `.claude/worktrees/`, the default location: reading files in it doesn't bring those root instructions in. The subagent's starting instruction files are supplied by the main conversation, which is how Claude Code treats any subagent running in its own worktree.